No traffic at all, not even one request to check that things work, should go through a customer's linked workspace during a particular gap in Enterprise Frontier Safeguards (EFS) setup. The gap exists for customers who use a key and lasts until that key is attached. A platform can attach the key together with the bucket in one Admin API request, or send it separately afterward and keep the workspace idle until then.